# Briefing for agent builders: Claude Code 2.1.326

Developers who plan, build and launch agents with Claude Code met four changes in version 2.1.326, released November 16, 2026. They are arranged here in the order that a project tends to reach them.

**Planning.** Long planning conversations can reach automatic compaction, which Claude Code starts by itself. In plan mode, the release made that compaction run on the model currently answering you, such as Opus under `opusplan`. The stated consequence was that it can cost more.

**Delegating.** When a subagent's plan needs your approval, Claude Code shows a card. After 2.1.326 the card offered exactly two choices, "Yes, and switch to default (ask each time) for this session" and "No". The arrow keys and Enter make the selection, and text that you type moves to No.

**Building.** The `/claude-api` skill gained a new default: it builds agents on Managed Agents. It departs from that default if you want to host the agent loop yourself.

**Launching.** The `--await-initialize` flag concerns the initialize request and the fields that it carries. Two launch styles, `--bg` and `--worktree --tmux`, never read that request, and they used to start without those fields. Version 2.1.326 refused the combinations instead, so both of these commands are rejected:

```bash
claude --await-initialize --bg
claude --await-initialize --worktree --tmux
```

A launcher that depends on the fields of the initialize request has to avoid both styles.